A skeptical board member at a mid-sized firm asks whether any company has yet earned money back from AI agents, or whether the returns are all promises. The 2026 State of AI Agents Report on claude.com put the statement directly to respondents: "Our investment in AI agents has already delivered measurable financial impact for our company." Overall, 80% agreed, 14% were neutral and 6% disagreed.

Agreement varied by size. Mid-market companies agreed most often, at 83%, followed by enterprises at 79% and startups and small and medium businesses (SMBs) at 72%. The board member's own size group was therefore the most positive. These are self-reported survey answers from the organizations themselves; the report states that most organizations are seeing concrete business value from their deployments.